**What does "Test setup" get to inspect on an EFS bucket?**

*Which of my bucket's settings can Anthropic see when the setup test runs?*

"Test setup" and later checks use the verify role, `anthropic-efs-${RoleDigest}-verify`, from the CloudFormation template for an Enterprise Frontier Safeguards (EFS) customer-held Amazon S3 bucket. That role can read the bucket's configuration: location, versioning, lifecycle, encryption, public access block, ownership controls, Object Lock, request payment, replication, metrics, inventory and the bucket policy.

Separate statements let it read bucket tags (`s3:GetBucketTagging`) and the Intelligent-Tiering configuration (`s3:GetIntelligentTieringConfiguration`). It can list reports under `inventory/` and `safeguards-data/inventory/`, and it can call `kms:DescribeKey` on the KMS key that encrypts the bucket. The role also writes, reads and deletes test objects under `verify/`.